**Can one subagent wake up another one, or is that only something the main conversation can do? Who gets the result?**

In Claude Code, a subagent can resume another agent if its tools include `SendMessage`. In an interactive terminal session, the resumed agent reports back to the subagent that resumed it, and that subagent waits for the result before finishing its own work.

There is one exception to that routing. When a subagent messages an agent it reports to, such as the launcher that started it, Claude Code resumes that agent without redirecting its results. A child that messages its launcher does not become the recipient of the launcher's output.